Priya is drafting instructions for turning her brand team's written guidelines into JSON checks. Her hand-made first attempt has four near-identical rules for four product categories, plus one giant rule mixing three demands.

The Claude Cookbook guide "Content policy enforcement with Claude" (Python) gives Claude six compilation rules in its compiler prompt, and they address both problems. Among them:

- Split scope (where a rule applies) from violation (what is wrong).
- Compile one clause that lists several values to a single `in` rule, not copies.
- Turn several requirements into several rules.
- Prefer an operator on an existing field, then a derived field (a yes/no question the model answers during extraction), then `uncompilable` (the list of clauses that map to no field and no judgment).
- Never invent fields.

Under these instructions, Priya's four duplicates would become one `in` rule, and her giant rule would become three.